# Permissive filtering in single-cell RNA-seq quality control

The single-cell-rna-qc skill belongs to the bio-research plugin in Anthropic's knowledge-work-plugins GitHub repository. It guides Claude through quality control (QC) of single-cell RNA-seq data in `.h5ad` or `.h5` files, following scverse best practices. Its standard pipeline calculates QC metrics, filters outlier cells using MAD (median absolute deviation) thresholds on counts, genes and mitochondrial percentage, removes genes detected in few cells, and draws plots.

The first of the skill's best practices is to be permissive with filtering. The default thresholds are deliberately set to retain most cells, and the stated reason is to avoid losing rare cell populations.

Mitochondrial content shows why the dataset itself has to be taken into account. The skill notes that some tissues naturally have higher mitochondrial content, and it gives neurons and cardiomyocytes as examples. It therefore asks that dataset-specific factors be considered when QC is run on such material.

Filtering is also checked by eye. The skill tells Claude to always review the plots made before and after filtering, to make sure that the filtering makes biological sense. The pipeline script `scripts/qc_analysis.py` saves three images for this review, by default in the `<input_basename>_qc_results/` directory:

- `qc_metrics_before_filtering.png` holds the pre-filtering visualizations.
- `qc_filtering_thresholds.png` overlays the MAD-based thresholds.
- `qc_metrics_after_filtering.png` shows the quality metrics after filtering.

The script also writes `<input_basename>_with_qc.h5ad`, which preserves the original data with QC annotations, alongside the filtered dataset `<input_basename>_filtered.h5ad`.